**Q: I searched all over platform.claude.com for how Claude Sonnet 5 did on safety evaluations and came up empty. Wrong site?**

Most likely, yes. The safety evaluations for Claude Sonnet 5 are written up in its system card, and that document lives on anthropic.com, outside the Claude Platform docs domain: https://www.anthropic.com/claude-sonnet-5-system-card. "System card" is the term to remember, since it names the document in which Anthropic reports this model's safety evaluations and deployment decisions. The card at that address is about Claude Sonnet 5 specifically. Sonnet 5 is a legacy model and Claude Sonnet 5.6 is the current Sonnet, so confirm that Sonnet 5 is the version you're actually researching.